Two overlapping canonical processes for Model Context Protocol proposals (SEPs) left contributors confused and could have drifted apart. Settling on one method was meant to give new contributors less to learn, keep the SEP corpus uniform, and ease upkeep for sponsors, who champion proposals through review. The method chosen as primary was the file-based, pull request workflow, established by the process proposal SEP-1850, created 2025-11-20. Its Final text describes the design as accepted and is not updated for later protocol changes.